`OTEL_LOG_TOOL_CONTENT=1` lets Claude Code record a `tool.output` span event on the `claude_code.tool` span of its OpenTelemetry traces (beta). Read and Bash calls can record it, and so can MCP tools, WebFetch and WebSearch on Claude Code v2.1.283 or later. Edit and Write calls record it only when `OTEL_LOG_TOOL_DETAILS=1` is set too. That second variable isn't scoped to Edit and Write, so it also adds tool arguments elsewhere in the telemetry.

```bash
export OTEL_LOG_TOOL_CONTENT=1
export OTEL_LOG_TOOL_DETAILS=1   # needed for Edit and Write
```